An HR director's list of approved AI tools has four entries, yet she keeps seeing meeting summaries and auto-drafted emails that came from none of them.

After the formal tool inventory, the ai-governance-legal plugin's cold-start interview (Anthropic's claude-for-legal repository) runs a shadow AI discovery step, asking what AI is actually in use beyond the approved tools. It covers three categories:

1. **AI embedded in already-approved tools**, such as Slack AI summaries, Microsoft Copilot, Salesforce Einstein, Gmail smart compose and Zoom AI Companion. Many organizations adopted these as productivity tools and never triaged them as AI.
2. **Consumer AI adopted informally** by employees without central approval: ChatGPT, Gemini, Claude, Perplexity.
3. **Vendor AI the company may not know about**, such as CRM scoring, document classification or HR screening features.